**Q: My understanding is that a Zoom Meeting SDK bot holding a valid on-behalf-of token still can't get in if that user hasn't arrived yet. Is that really so?**

That is correct, and the Linux Meeting SDK bot guide in the partner-built Zoom plugin (`anthropics/knowledge-work-plugins`) marks it as critical. A bot joins "on behalf of" a Zoom user by presenting that user's OBF token. The guide calls this user the owner, and states that the bot cannot join until the owner is present in the meeting. This restriction is the reason the guide considers join retry logic essential: the bot keeps trying at a configurable interval until the owner joins, and stops after a set number of attempts.